Monday's launch plan for a laundry-pickup app reads, in full: "change the client, deploy, send all customers over." The app, a nightly route job, and two developers' test scripts all call Claude.

A migration from Claude Models on Google Cloud (Google managed) to Claude Models on Google Cloud (Anthropic managed), the Claude API run by Anthropic through a Google Cloud project, has more steps around that code change. After account setup, each identity that makes calls is granted the IAM role `roles/claude.user`. Here that means the identities behind the app, the job, and both developers. Next comes installing the SDK package that provides the new client.

At the end, the team first runs a test request to confirm the setup works, and only then runs its own code. Before production traffic moves, it checks the rate limits for the Anthropic managed offering.